# Worked example: tracing a `git` hook in Claude Code

A team wants a policy script to run before Claude Code executes `git` commands, but not before every shell command. They write a `PreToolUse` hook, which fires ahead of a tool call. Its `matcher` selects the `Bash` tool, and the handler's `if` filter narrows that to commands matching `git *`:

```json
{
  "hooks": {
    "PreToolUse": [
      {
        "matcher": "Bash",
        "hooks": [
          {
            "type": "command",
            "if": "Bash(git *)",
            "command": "\"$CLAUDE_PROJECT_DIR\"/.claude/hooks/check-git-policy.sh"
          }
        ]
      }
    ]
  }
}
```

Four Bash commands show how the filter decides:

1. `git push` triggers the script because the command name matches.
2. `npm test && git push` triggers it too. Claude Code checks each subcommand, and the second one matches.
3. `echo $(git log)` triggers it, since commands inside `$()` and backticks are examined and `git log` is among them.
4. `echo $(date)` leaves the script idle, because neither subcommand fits `git *`.

Now suppose the team tightens the filter to `Bash(git push *)`, hoping for fewer runs. The fourth case flips, and `echo $(date)` starts the script. A pattern that specifies more than the command name runs the hook anyway whenever the command contains `$()`, backticks or `$VAR`.

One further case sits outside the pattern altogether. If Claude Code is unable to break the Bash input into subcommands, the hook runs with no pattern applied. The script may therefore be started for commands unrelated to `git`, and the team should rely on the permission system, not this hook, to enforce an allow or deny.